Only the Pro, Max, and Ultra plans include the beta for home screen widgets that Claude builds in the Android app. On a plan without widgets, a Claude-made widget displays "This widget isn't available for this account." One cleanup step goes with that message: when a scheduled task feeds the widget, go to Scheduled and delete the task, since a scheduled task keeps running until it's deleted.